After clicking Run, Lena sees nothing new in her browser for a while. She is a QA engineer evaluating Anthropic's AskUserQuestion HTML previews demo, the TypeScript branding assistant built on the Claude Agent SDK, and she can't tell whether it has hung.

The terminal where she ran `npm run dev` has the answer. The demo's Node.js server logs every stream event, meaning each event that arrives after it calls the SDK's `query()`. She will see lines such as:

```
[stream] system/init
block: tool_use (AskUserQuestion)
```

The second line marks Claude calling `AskUserQuestion`, the tool that carries clarifying questions to the user. With these logs a developer can follow the flow as it happens. A pause is not unusual, because each preview is a full HTML fragment and generating them can take a moment.